Two agents in Claude Managed Agents can use the same vault and still present different identities when calling an MCP server. Each one's grant, the short-lived JWT signed by Anthropic, includes its own agent ID, and neither agent uses the other's access token. This works because the stored credential names the target server and not the caller. That credential is the `wag` type, from the workload authorization grants beta that organizations request on the Claude API.